`bedrock-invoke`, set as `inference.gateway.format`, is a request format that a self-hosted Claude Managed Agents server can use for a model gateway under `inference.provider: gateway`. In `inference.gateway.url`, write `{model}` at the spot where the model ID belongs. For this format, `inference.gateway.streaming` is `false` by default. Turning it on sends the streamed call to the configured URL with `-with-response-stream` appended.

```yaml
inference:
  provider: gateway
  gateway:
    format: bedrock-invoke
    url: "https://gateway.example.com/model/{model}/invoke"
    streaming: true
```

Here the streamed call's path ends in `/invoke-with-response-stream`.